After years of mixed tooling, a fleet telematics company has admin code in Go, C# and shell scripts. An engineer porting the "which buckets has this customer registered" lookup from Go to C# copies the filter name unchanged, and it doesn't match.

The lookup lists External Storage, the Admin API's name for the buckets registered for Enterprise Frontier Safeguards (EFS), through `GET /v1/organizations/external_storage`. Its `user_profile_ids[]` filter takes up to 10 user profile IDs and is spelled differently across Claude Platform's SDKs and CLI:

| Language or tool | Filter name |
|---|---|
| Python, TypeScript, Ruby | `user_profile_ids` |
| C# | `UserProfileIds` |
| Go | `UserProfileIDs` |
| Java | `.addUserProfileId()` |
| PHP | `userProfileIDs` |
| Rust | `.user_profile_ids()` |
| CLI | `--user-profile-id` |

Go ends the name in `IDs` while C# ends it in `Ids`, so the C# port needs `UserProfileIds`. The shell scripts pass `--user-profile-id`.